Skipping a second upload avoids a duplicate that you could not remove, since a single plugin version cannot be deleted in Claude Platform's Plugins API. Skip it when the plugin's version list, read after a `5xx` or a lost response, shows a newer version that you can identify as your own. That version is the outcome of your upload, so continue with it. This is the "found" branch of the check that follows a failed Create a version request.